An expired HTTP session or a stdio child process that has exited does not force a manual reconnect in the experimental `mcpdo` client for Model Context Protocol (MCP) servers. The next command on that connection triggers a transparent re-dial using the credentials already stored, a behavior known as self-healing. Running `mcpdo connect` a second time is needed only after an error of type `auth_required`.